A protein biochemist keeps learning about relevant work only when it appears in a journal, long after the authors first shared the manuscript online. She wants to ask about new, unpublished studies in a chat and get short summaries back.

The bioRxiv connector in Claude fits this need. It gives Claude access to two preprint servers, bioRxiv and medRxiv, where scientists post manuscripts before peer review. With the connector set up, Claude can search for preprints, retrieve them and summarize them, so she can follow emerging research months before traditional peer-reviewed publication. The integration relies on Claude's ability to use remote connectors. Once she has connected it, she can type a request such as "What are the most recent cancer immunotherapy preprints on bioRxiv?" and ask for summaries of the results, remembering that these manuscripts have not been peer-reviewed.